A `type: "file"` resource gives a new Claude Managed Agents session (beta) an input file. Its `file_id` comes from a prior upload, so the Ruby program first requires `pathname` and calls `client.beta.files.upload` with a `Pathname`. The resource hash is then listed in `resources:` at session creation, and its `mount_path` decides where the file is mounted.

```ruby
require "pathname"

file = client.beta.files.upload(file: Pathname("data.csv"))
session = client.beta.sessions.create(
  agent: agent.id,
  environment_id: environment.id,
  resources: [{type: "file", file_id: file.id, mount_path: "/data.csv"}]
)
```